One label or two? A developer at a boutique hotel chain has named the concierge's credential store "Alice" and assumes the Slack login placed inside it needs no name of its own.

In Claude Managed Agents, a vault (the store for MCP server credentials) and a credential within it each have a `displayName`. The Anthropic Java SDK's beta client sets them on different builders. The vault's label goes on `VaultCreateParams.builder()`. The credential's label goes on `CredentialCreateParams.builder()`, the same builder that takes the credential's `auth`.

```java
// vault
VaultCreateParams.builder()
    .displayName("Alice")

// credential
CredentialCreateParams.builder()
    .displayName("Alice's Slack")
    .auth(oauthParams)
```

Here `oauthParams` stands for a built `BetaManagedAgentsMcpOAuthCreateParams`. The finished vault params go to `client.beta().vaults().create`, and the credential params go to `client.beta().vaults().credentials().create(vault.id(), ...)`. One name says whose vault it is, and the other says which login the credential is.